**Q: I assume I can add GitHub Actions as a trusted issuer with my Admin API key, since the curl sample uses `$ANTHROPIC_API_KEY`. Right?**

No. The Claude API's beta Create Federation Issuer endpoint does not accept Admin API keys. The variable name is misleading: the bearer token has to be an OAuth access token with the `org:admin` scope. You can get one from `ant auth login --scope org:admin` or from a workload identity federation rule. With that token in the variable, this request registers GitHub Actions as an OIDC issuer that Anthropic trusts for your organization:

```bash
curl https://api.anthropic.com/v1/organizations/federation_issuers \
    -H 'Content-Type: application/json' \
    -H 'anthropic-version: 2026-10-21' \
    -H "Authorization: Bearer $ANTHROPIC_API_KEY" \
    -d '{
          "issuer_url": "https://token.actions.githubusercontent.com",
          "name": "github-actions"
        }'
```